**I've got a few related Claude skills, and one of them depends on a connector. How do people get the whole set in one install?**

Build a plugin that contains them. A plugin is the packaging to use when several custom skills, or a skill together with the connector it uses, should be installed as one unit. The pairing with a connector is useful because an MCP connector is what supplies live data from another service. A skill can tell Claude how to use that connector but can't reach the service itself.

You can also submit the plugin to the directory. A submission isn't listed right away, because Anthropic checks the plugin before listing it.